**The thread helper sends the resumption token**

The thread helper in the Claude SDK supplies the resumption token when a developer resumes a paused turn on a message thread with Resumable Messages (beta header `resumption-2026-10-08`). The developer has two ways to resume. One is to create a new tool runner on the thread, and the other is to send a request with no messages. Neither requires passing the token by hand.